A weekly job that summarizes the same uploaded document with Claude will break in its second week if the document was uploaded with a one-day lifetime. The request still names the file by `file_id`, but a message that references an expired file fails. The cause is the Claude Files API's optional expiry, which the TypeScript SDK sets through `expires_in_seconds` on `client.files.upload` (86400 for one day).